Priya is a backend developer at a podcast network who wants to send recorded episodes to Zoom for transcription, but she does not know which host to call or where the official endpoint definitions live. The scribe skill of the Zoom plugin, a partner-built Claude plugin in Anthropic's knowledge-work-plugins GitHub repository, includes an API reference for Zoom AI Services Scribe that answers both questions.

The reference gives the base URL as `https://api.zoom.us/v2`, so a path such as `/aiservices/scribe/jobs` is appended to that address. It names two canonical sources. The machine-readable OpenAPI JSON is at https://developers.zoom.us/api-hub/ai-services/methods/endpoints.json, and the docs overview is at https://developers.zoom.us/docs/ai-services/scribe/. Priya can use the plugin's reference for a compact view of endpoints and fields, and open those two Zoom pages when she needs the original definitions.